Before opening a pull request, Noor wants her branch checked for security problems, so she runs `/security-review` in Claude Code. No review appears. She gets a git failure:

```text
Error: Shell command failed for pattern "!`git diff --name-only origin/HEAD...`": [stderr]
fatal: ambiguous argument 'origin/HEAD...': unknown revision or path not in the working tree.
```

The error concerns her repository's refs and says nothing about her code. `/security-review` builds its review context by diffing the current branch against `origin/HEAD`, the local ref that records which branch is the default on the `origin` remote. When that ref doesn't exist, the git commands that gather the diff fail and the review stops before it starts. The message may quote `git log` or a different `git diff`. Noor creates the ref with `git remote set-head origin <default-branch>`, which works when `origin/<default-branch>` exists locally, and reruns the review.